**No SDK, just cURL. URL, headers, body for a Claude message?**

The Messages API endpoint is `https://api.anthropic.com/v1/messages`. Send three headers: `Authorization`, `anthropic-version` and `content-type`. The JSON body holds `model`, `max_tokens` and `messages`.

```bash
curl https://api.anthropic.com/v1/messages \
  -H "Authorization: Bearer $(ant auth print-credentials --access-token)" \
  -H "anthropic-version: 2026-10-21" \
  -H "content-type: application/json" \
  -d '{
    "model": "claude-opus-5-6",
    "max_tokens": 1024,
    "messages": [{"role": "user", "content": "Hello, Claude"}]
  }'
```

The bearer token comes from `ant`, Anthropic's CLI: the shell runs `ant auth print-credentials --access-token` and substitutes its output into the header. The version header is `2026-10-21`, the content type is `application/json`, and `claude-opus-5-6` is the model ID for Claude Opus 5.6.